Updating the AI Governance Plugin from Anthropic's claude-for-legal GitHub repository does not wipe out a team's configuration. The practice profile for `ai-governance-legal` is kept in a file that persists through plugin updates:

```
~/.claude/plugins/config/claude-for-legal/ai-governance-legal/CLAUDE.md
```

Its contents come from two inputs, an interview with the user and the team's seed documents, and the skill that writes it is cold-start-interview.